Anthropic's guide to deploying Claude Cowork across the enterprise, announced on April 29, 2026, contains a maturity model for adoption of the product. The model has five levels. It starts at chat Q&A, where a person asks a question and gets an answer, and it ends at department-wide plugins.